A contractor delivers the same plugin inventory tool to two clients. At the first, every call is rejected as a bad request. At the second, even the basic listing URL appears not to exist.

The Plugins API explains both symptoms through its status codes. It is available to Claude Enterprise organizations only, and an organization of another type gets `400` with the message `this endpoint is not supported for this organization type`. A `400` also covers invalid input, an operation that does not apply to the plugin or marketplace, and a query parameter the endpoint does not recognize. The contractor should read the first client's error message and check for stray parameters.

A `404` means that a resource was not found. It is also returned when the API is not enabled for the organization, so that the endpoints read as nonexistent. A `404` on `GET /v1/organizations/plugins` at the second client points to that cause.